**Keeping all the pictures and all the reasoning**

Users of a design-review chat may upload dozens of mockups, and the token total grows with each one. Dropping old uploads on the client edits the history, which on Claude API models with preserved thinking (Opus 5.5+ and Sonnet 5.5+ among them) invalidates the thinking that came later. A single approach loses nothing: make every picture small enough on arrival that the whole set can stay in the conversation, then leave it alone. This preferred approach is downscaling at ingestion.